Building comes first and cleanup comes last when a Claude Enterprise organization moves off an MCP tunnel that can't be upgraded in place. The team creates a new tunnel, gets its connectors added, and has members connect to them. Only then are the old connectors removed, the old install stopped, the old tunnel archived, and its credentials deleted, in that sequence. This is how to replace a tunnel whose page in claude.ai reads "This is a beta tunnel".